**Pre-release checklist: Go code that calls Claude Fable 5.2**

Run through these items before shipping Claude Go SDK code that uses `claude-fable-5-2`. They concern refusal fallbacks, the mechanism that lets another model serve a request after a policy decline.

- [ ] **A fallback is configured.** Fallbacks are opt-in. When none is set up, a refused request simply stops. The recommended default for Claude Fable 5.2 code is to opt in.
- [ ] **The mechanism matches the platform.** The server-side `Fallbacks` parameter is documented for two platforms only: the Claude API and Claude Models on Google Cloud (Anthropic managed). Any other platform calls for the client-side middleware in `lib/betafallback`.
- [ ] **Server-side requests carry both the parameter and the beta.** With Claude Opus 4.8 as the fallback model, the request to `client.Beta.Messages.New` looks like this:

```go
params := anthropic.BetaMessageNewParams{
    Model:     "claude-fable-5-2",
    MaxTokens: 16000,
    Betas:     []anthropic.AnthropicBeta{anthropic.AnthropicBetaServerSideFallback2026_07_01},
    Fallbacks: anthropic.BetaFallbacksParamUnion{
        OfBetaFallbackArray: []anthropic.BetaFallbackParam{{Model: anthropic.ModelClaudeOpus4_8}},
    },
    Messages: []anthropic.BetaMessageParam{ /* ... */ },
}
resp, err := client.Beta.Messages.New(ctx, params)
```

- [ ] **Client-side middleware comes first.** If the client is built with a `bedrock.With...` or `vertex.With...` option, read the arguments of `anthropic.NewClient` from left to right. `betafallback.BetaRefusalFallbackMiddleware` has to appear ahead of the platform option.
- [ ] **On such a client, no call attaches the middleware by itself.** Passing it to one individual call has the same result as listing it after the platform option: it does nothing and reports no error, so a clean log doesn't prove that this item passes.